# Choosing a Claude Code Action workflow: new contributors, a checklist or a schedule

The solutions guide for Claude Code Action, the GitHub action in `anthropics/claude-code-action` that runs Claude Code on pull requests and issues, offers ready-to-use workflows. These questions separate three of them.

**Should new or external contributors face stricter review criteria?** Use "Review PRs from External Contributors". It fires on the `pull_request` types `opened` and `synchronize` (new commits), and the job runs only when this condition holds:

```yaml
if: github.event.pull_request.author_association == 'FIRST_TIME_CONTRIBUTOR'
```

The guide attaches a warning to this choice. First-time contributors' pull requests come from forks, and the workflow as written doesn't run Claude on fork pull requests. Anyone who wants to allow them is told to read the action's Security documentation beforehand.

**Does the team have specific criteria to enforce in review?** Use "Custom PR Review Checklist". It has the same `opened` and `synchronize` triggers, and the criteria go into the `prompt` as a structured Markdown checklist. The example prompt has Claude check whether each item is satisfied, comment on the ones that need attention, and post a summary comment with the checklist results.

**Is the work regular upkeep of the repository?** Use "Scheduled Repository Maintenance", which starts from a timer instead of a pull request. A `schedule:` trigger runs it every Sunday at midnight, and `workflow_dispatch:` adds a manual trigger.

```yaml
on:
  schedule:
    - cron: "0 0 * * 0" # Every Sunday at midnight
  workflow_dispatch: # Manual trigger option
```

The expected result of this third workflow is a weekly maintenance report in the form of a GitHub issue.